Felix, a network engineer, wants proof that an allowed address really is reachable from inside a sandbox. He runs a quick request in it from his own terminal, and the connection fails.

In the `openshell/` demo of anthropics/claude-quickstarts, the NVIDIA OpenShell policy allows six routes, but its network rule names one program: `/usr/local/bin/ant`. The rule covers `ant` and the processes that `ant` starts. The agent's shell qualifies because it is a child of the worker, `ant beta:worker run`. A command launched through `openshell sandbox exec` is not a child of the worker, so `curl` run that way fails even on one of the six routes:

```
curl: (7) Failed to connect
```

That result says nothing about what the agent can reach. Felix has to test the network policy through a Managed Agents session.